Suppose a company's staff want to book meeting rooms by asking Claude in a chat, using the Claude app in a browser or on their phones. The developers' booking tool runs only on their own computers, and neither a web page nor a phone app is able to launch it there. The fix is to make the tool, an MCP server, available remotely: the developers switch it to HTTP, protect it with sign-in, and put it on a hosting service at a public HTTPS URL.